**Multiagent session: agent A hands agent B a URL. Can B fetch it?**

That depends on how agent A got it. In a multiagent Claude Managed Agents (beta) session, `web_fetch` opens a URL passed along by another agent only when the URL reached that other agent through an accepted source, such as user message text or the address of a web search result. A URL that came to agent A only from `bash` output or an MCP tool result doesn't qualify.

One case deserves attention. The result of a directly called custom tool, meaning a tool your application runs, is an accepted source even when Claude authored the text in it. A tool that repeats its input back is an example.